**Specification: a CI lint step for raw schemas sent to Claude Sonnet 5.6**

**Purpose.** The repository holds hand-written JSON schemas for Claude structured outputs, meaning JSON outputs (`output_config.format`) and strict tool use (`strict: true`). The lint step fails a build when a schema uses something that the feature doesn't support.

**Rule 1: closed objects.** Each object, at any depth, must set `additionalProperties: false`. Flag objects that omit it, and flag any other value, because only `false` is supported.

**Rule 2: string fields.** The supported formats are `email`, `uri`, `hostname`, `ipv4`, `ipv6`, `uuid`, `date`, `time`, `date-time` and `duration`. Flag `minLength` and `maxLength`, which are unsupported.

**Rule 3: no `nullable`.** This keyword belongs to OpenAPI and is not part of JSON Schema. Claude Sonnet 5.6 and Claude Opus 5.6 answer it with a 400. The lint message should suggest a type list:

```json
{"type": ["string", "null"]}
```

Where the field uses `enum`, `const` or `allOf`, the message should suggest `anyOf` with `{"type": "null"}`:

```json
{"anyOf": [{"type": "string", "enum": ["low", "high"]}, {"type": "null"}]}
```

**Rule 4: no foreign keywords.** On the same two models, any keyword outside JSON Schema returns a 400; a custom `x-order` is one example.

**Scope.** Run rules 3 and 4 on generated and imported schemas as well. Pydantic's `json_schema_extra`, Zod's `.meta()` and an MCP server's schema can each introduce such keywords, and the SDKs don't remove them from strict tools or raw schemas.